**Dialogue: the search that ran out of money**

Two engineers are closing a measured latency search on their Claude API service. Such a search tests many candidate changes (levers) against an eval. Spending has come down to the amount held back for the final re-run, and several levers never ran.

*Priya:* I'll delete the rows we didn't reach. They have no numbers.

*Tomás:* Leave them in. The options table is the report's record of what was tried, and it lists every lever we looked at, tested or not. Those rows get the status "not tried" plus a reason.

*Priya:* So "out of budget" on all of them?

*Tomás:* Only where that's the cause. One lever was outside what the user requested, so that's "not asked for". Another can't be judged without an eval, so "needs an eval". The paid one is "above your cost limit".

*Priya:* That one's short, at least.

*Tomás:* It needs the price beside it. And the user never named a cost limit per task, so we were on the default. In that case the row has to say that no extra cost was agreed.

*Priya:* I drafted a diff for one untested lever. Which tag?

*Tomás:* Tags come from the status. There are three: *measured*, *quality not checked* and *proposed*. "Not tried" maps to *proposed*.

*Priya:* Where does the reader see the spending itself?

*Tomás:* Under "the rules written beforehand". Alongside the rules, that part gives the measuring budget the user approved and the amount we spent.